`result.result.type` states the outcome of one request in Claude's Message Batches API. Its value is `succeeded`, `errored`, `canceled` or `expired`, and a request that comes back `expired` should be resubmitted. A `switch` in the TypeScript SDK covers all four cases for the created batch `messageBatch`.

```typescript
for await (const result of await client.messages.batches.results(
  messageBatch.id,
)) {
  switch (result.result.type) {
    case "succeeded":
      console.log(`[${result.custom_id}] Succeeded`);
      break;
    case "errored":
      console.log(`[${result.custom_id}] Errored`);
      break;
    case "canceled":
      console.log(`[${result.custom_id}] Canceled`);
      break;
    case "expired":
      console.log(`[${result.custom_id}] Expired - resubmit`);
      break;
  }
}
```